**`model`: take it from the API response**

`model` on a `results.jsonl` row, the per-case record in a `/claude-api hillclimb` loop, must be copied from the Claude API response. The app's configuration is the wrong place to read it.

```json
{ "model": "claude-opus-5-6",
  "usage": {"input_tokens": 1200, "output_tokens": 480} }
```

The reason is pricing. `cost_usd` is derived by applying the rates of this value to the row's `usage`, and a value taken from the response means a model swap can't leave an outdated rate in the cost.